How many rounds does it take to look up an antique clock's current bid? The developer of an auction-watching app hard-coded two requests. On simple listings the second reply is an answer, but on others it contains more tool calls, and users see a blank message.

The count isn't fixed with the browser use tool (`browser_toolset_20260801`). After each round, a model such as `claude-opus-5-6` reads what the app returned, which may be page text, accessibility trees, screenshots or tab state. Two outcomes are possible. If Claude needs more, it returns further member calls (browser operations like `left_click` or `screenshot`), and the app runs them in order and answers each one again. Otherwise Claude writes a text response for the user.

The app should loop: while a response has `stop_reason: "tool_use"`, execute the calls and send back results, and display the text once Claude stops requesting actions.